`model`, `system` and `tools` are properties of the agent object in Claude Managed Agents, set when the agent is defined, for instance through `client.beta.agents.create` in the TypeScript SDK. They hold the model, the system prompt and the tool list. A session may still override them by using the `agent_with_overrides` form of its `agent` field. Such an override applies to that one session only.